**Select** and **Ask Claude** are two controls in the Claude Science single-cell map, the interactive viewer that draws each cell as a dot. Together they let a user question Claude about one chosen group of cells. The order is fixed: click **Select**, draw around the cells of interest, and then click **Ask Claude**. The viewer is available on a computer after Claude Science has been added to Claude.